**Why a user cannot set up on-device Microsoft 365 access alone**

A Claude Desktop on 3P user cannot create on-device Microsoft 365 access on their own, even though the software for it is already on their machine. The Microsoft 365 server is built into the app, and no separate package has to be installed. It turns on only when managed configuration from the organization includes it. Until an administrator deploys that configuration, the local Microsoft 365 connector stays inactive.